An amateur football league keeps its bylaws in Word and its fixtures in Excel. The volunteer building a question bot for coaches plans to attach both files to the request exactly as they are.

That plan needs one more step, because the `document` block of the Claude API doesn't support some file types, .docx and .xlsx among them. The way through is to convert such files to plain text first and include that text directly in the message content.

To get citations, which link each claim to its supporting passage, the converted text can be sent inline as a plain text document:

```json
{
  "type": "document",
  "source": {
    "type": "text",
    "media_type": "text/plain",
    "data": "Text converted from the bylaws..."
  },
  "title": "League Bylaws",
  "citations": { "enabled": true }
}
```

Character indices in the citations then refer to this converted text.